**Naming an agent type when spawning a teammate**

A subagent definition is applied to a Claude Code agent team teammate by naming it in your request to Claude. A teammate is a separate Claude Code instance spawned by the lead session. With a definition called security-reviewer, the request looks like this:

```text
Spawn a teammate using the security-reviewer agent type to audit the auth module.
```

Claude Code then reads the named definition and applies parts of it to the new teammate. Agent teams are experimental, so set `CLAUDE_CODE_EXPERIMENTAL_AGENT_TEAMS=1` in settings.json or your environment first.